**Which field should I use as the key for a chat bubble, so the live text and the finished Claude Managed Agents reply land in the same place?**

Use the ID announced in `event_start`. With event deltas (beta) turned on, one value runs through the whole preview:

```text
event_start     {"event": {"type": "agent.message", "id": "sevt_01abc..."}}
event_delta     {"event_id": "sevt_01abc...", "delta": {...}}
agent.message   {"id": "sevt_01abc...", "content": [...]}
```

`event_start.event.id`, every `event_delta.event_id`, and the buffered message's `id` are always identical. Create the bubble at the start, grow it with each delta, and replace its text when the `agent.message` with that `id` comes in. The buffered event is the last thing the connection delivers for that `id`, so the bubble needs no further updates from that connection.